A developer wiring a pillowcase catalog into a shopping assistant has one description for the whole set, but a separate photo for one color. He asks whether he must repeat the text and picture for every size and color.

He does not. In the backend model of Anthropic's commerce-agents repository, the title, description and image describe the family, the record that carries the `options`. Each variant, the record with `option_values` and `variant_of`, inherits those fields and may override any of them, such as a color with its own image. Inside the family's details, every variant is a compact row: id, option values, price, stock, and only the fields that differ. So he puts the shared description and picture on the family and adds an image only to the row of the color that has its own.